**Q: Slash commands for the Tavily plugin in Claude Code?**

Five commands invoke the Tavily plugin's skills directly:

```
/tavily-search
/tavily-extract
/tavily-crawl
/tavily-map
/tavily-research
```

Each matches one of the plugin's abilities. `/tavily-search` searches the web, `/tavily-extract` pulls clean content from URLs, and `/tavily-crawl` crawls websites into local markdown files. `/tavily-map` discovers all the URLs on a site, and `/tavily-research` synthesizes multiple sources into a cited report. The commands are one way in, and ordinary prompts are another: the plugin's listing says that asking Claude to search the web leads it to use Tavily automatically.